`Anthropic\Core\Exceptions\WebhookException` is the exception class of the Claude PHP SDK that a Claude Managed Agents webhook handler should be ready to catch. It is thrown by the beta method `$client->beta->webhooks->unwrap()`, which checks a request's signature against `ANTHROPIC_WEBHOOK_SIGNING_KEY`. When the exception is thrown, the method does not return the typed event.

```php
use Anthropic\Core\Exceptions\WebhookException;

try {
    $event = $client->beta->webhooks->unwrap(
        file_get_contents('php://input'),
        getallheaders(),
    );
} catch (WebhookException $e) {
    // no typed event was returned
}
```